Plugin stacking means layering several Claude Cowork plugins in the same session, and Anthropic's guide calls it the biggest unlock for the company's product managers. The team layers the productivity plugin for personal context and calendar, the data plugin for live analytics, the sales plugin for customer insights from calls and tickets, and the product plugin for PRD (product requirements document) structure and roadmap methodology. Before Claude Cowork, the guide says, Claude couldn't help with core PM work such as strategy, roadmaps and PRDs because it lacked organizational context.